Role assignment can open a prompt designed to reduce Claude's hallucinations. Example prompts start with phrases such as "As our M&A advisor" or "As our Data Protection Officer." The material then arrives through a variable inside tags, and the grounding or verification instructions come after it. All of these parts sit in the user message. The start of one such prompt reads:

```text
As our Data Protection Officer, review this updated privacy policy for GDPR and CCPA compliance.
<policy>
{{POLICY}}
</policy>
```

Instructions to extract exact quotes and to analyze only from those quotes follow the closing tag.